`skills/general/references/community-repos.md` is a reference file in the partner-built Zoom plugin, a Claude plugin kept at `partner-built/zoom-plugin` in Anthropic's `knowledge-work-plugins` GitHub repository. Titled "Official Zoom Sample Repositories", the file is a curated list of repositories that Zoom publishes under github.com/zoom, organized by product or SDK. Its groups include Zoom Apps SDK, RTMS (Real-Time Media Streams), Team Chat & Chatbots, Cobrowse SDK, and Tooling & Utilities. Each entry gives a repository link, a star count where one is recorded, and a short description.